**`claude --bg` and ambiguous arguments**

`claude --bg` was changed in Claude Code 2.1.359 (January 5, 2027) to exit with an error when given arguments that it could misread. Three examples were named: `-c-verbose`, a `--resume` value that starts with a dash, and piped text consisting of one dash-led word. The fix for joined options is to type them apart:

```
-c --verbose
```